Breaking Claude activity down six ways at once, by model, workspace, API key, service tier, product and actor, is one more than a single request allows. The beta Usage and Cost Analytics API caps grouping at five dimensions, whether you read token and request counts from `/usage` or USD cost from `/cost` under `/v1/organizations/analytics/`. Drop one, say `api_key_id`, and that field is `null` in the results. The dimensions you keep are passed through `group_by[]`.